For building a product tour or a live sales demo, the Claude marketplace carries a plugin that describes its method in two parts: putting demo data in and capturing screens. The result, by the listing's account, is an interactive product demo. That plugin is named Reprise, and its page can be found at claude.com/marketplace/plugins/reprise.